Customers of a bike repair shop type into its chat in bursts: "my brakes squeak", then "only the rear one", all before any reply arrives. The developer has been gluing these fragments into one string, believing that user and assistant turns must strictly alternate.

The Claude Messages API allows consecutive messages with the same role in the `messages` list and combines them into a single turn. Each fragment can therefore be appended as its own entry, as in this call with the Anthropic Python SDK:

```python
import anthropic

client = anthropic.Anthropic()
response = client.messages.create(
    model="claude-opus-5-6",
    max_tokens=1024,
    messages=[
        {"role": "user", "content": "My brakes squeak."},
        {"role": "user", "content": "Only the rear one."},
    ],
)
```

Both entries are treated as one user turn, so the developer can delete the joining code without inserting placeholder assistant replies between fragments.